**Format for recommended actions in the executive-briefing skill?**

Each one is a numbered item with three parts: the action, its owner and its timeline. The one-page template of the executive-briefing skill, part of the research agent in Anthropic's claude-agent-sdk-demos repository, shows these lines under the heading RECOMMENDED ACTIONS:

```
1. [Action] - [Owner] - [Timeline]
2. [Action] - [Owner] - [Timeline]
3. [Action] - [Owner] - [Timeline]
```

A reader of the briefing can therefore see on a single line what should be done, who is responsible for doing it and on what timeline.